**What the advisor tool already tells the executor**

`advisor_20260301`, the beta advisor tool in the Claude Messages API, arrives with its own description. That text nudges the executor (the faster model running the task) to consult the higher-intelligence advisor model at two moments: near the beginning of a complex task, and whenever difficulty arises. For research tasks this default is typically sufficient, so developers generally add no advisor-specific instructions. Coding tasks differ, since the executor tends to under-call there without steering.